**We log the diagnosis header from Claude Fable 5.1 responses and treat it as our to-do list. Is anything missing from it?**

Yes, whenever one request carries several edits to content that was already sent. The Claude API's preserved-thinking check compares each `thinking` block's `signature` with the `system` prompt, `tools` and earlier messages in the request. With several edits present, the API reports only the earliest: the header names the cause for the first thinking block that failed, and the kind says `multiple`. The remaining edits go unnamed. For the complete list, take that conversation's first-break pair, the two requests between which its thinking first broke, and run `prefix_diff.py` on it. Each printed line is one edit.